A report can appear correct while resting on the wrong assumption. "Labor percent" might divide by revenue or by total costs, and a run might span a calendar month, the trailing 30 days, or the month to date. Guessing wrong on either point yields numbers that seem fine but are quietly off, which is judged worse than bothering the owner with a question. For that reason the denominator and the period are the two questions that report-builder, a skill in Anthropic's Small Business plugin, says to ask in nearly every case.